**Q: Porting our Claude Managed Agents setup from Python to Go and Java. Do the `multiagent` field names carry over unchanged?**

The casing changes by SDK. The list of already created agents that Python and JSON call `predefined_agents` is `predefinedAgents` in Java and PHP, and `PredefinedAgents` in C# and Go. C# and Go also capitalize the enclosing blocks: `multiagent` becomes `Multiagent`, `subagents` becomes `Subagents`, and `workflows` becomes `Workflows`.

For your Go port, that means `PredefinedAgents` under `Subagents` or `Workflows`, inside `Multiagent`. For Java, the list is `predefinedAgents`. The meaning is the same everywhere: one list for agents the session's agent can delegate to, and another for agents a workflow can use. Managed Agents is in beta, and on Amazon Bedrock the block takes only the `coordinator` type.